**No error, no thinking block: check when the setting was switched**

A Claude API request succeeds, nothing signals a problem, and yet the response has no thinking. If the application adjusted its thinking configuration just before sending back a tool result, the timing is a possible cause. The API can drop thinking for such a request without reporting anything. This is the effect of changing the thinking setting during a tool loop, and it is avoided by holding the change until a point between turns.